**Our groups come from SCIM-style syncing with our identity provider. Do those show up in hook payloads, or only ones made in claude.ai?**

Both kinds show up. Inference hooks, available only to Claude Enterprise organizations, send your AI security server (the HTTPS service that returns allow or deny verdicts) an `actor` object. Its `groups` field names the groups the user is in, whether someone created them in claude.ai or your identity provider provisioned them. Each entry is an object that gives one group's `name`:

```json
"groups": [{ "name": "Finance" }]
```

When the user belongs to no groups, you get an empty list. A null or absent value is a separate case, meaning the groups aren't known.